**I run quality at a drug developer, and our scientists are skeptical of AI. Does Anthropic's life sciences guide deal with the groundwork needed before a rollout, or does it jump straight to tools?**

It starts with the groundwork. "Lay the foundation," the first part of The Enterprise AI Transformation Guide for Life Sciences from Anthropic, explains how to secure executive sponsorship, how to build cross-functional coalitions, and how to address scientific skepticism directly. For someone in your role, the most relevant piece may be its governance frameworks, which Anthropic says compliance and quality teams can sign off on before the first user logs in.